**Custom** is the role type a member must have for any custom role to apply, including a role with the Enterprise-plan **Claude Tag Admin** permission. Set it on the **Members** page at `claude.ai/admin-settings/members`, or in your identity provider if member roles are managed there. With the role assigned through a group and the type changed, the member can open **Claude Tag** under **Products** in **Organization settings**. If it isn't listed yet, they should refresh the page.